After a merger, a ski-resort booking company runs one service on Amazon Bedrock and another on the Claude API. A developer wants a single configuration constant naming Claude Opus 5.6 for both, and for whatever platform comes next.

One constant almost works, but Amazon Bedrock (bedrock-runtime) is the exception. The two IDs for Claude Opus 5.6 are:

```text
global.anthropic.claude-opus-5-6
claude-opus-5-6
```

The first belongs to Amazon Bedrock (bedrock-runtime). The second is used on the Claude API, Claude Platform on AWS, Microsoft Foundry, and Claude Models on Google Cloud, in both its Google managed and Anthropic managed forms. Claude Platform on AWS takes the short ID, so keying the setting on "AWS" alone would be wrong; key it on the specific platform. On Microsoft Foundry, Claude Opus 5.6 also requires the **Hosted on Anthropic** hosting option.